**Symptom table for the claude-api skill's eval reports**

The claude-api skill renders eval results as `report.html`, using either the full viewer (`build-report.mjs`) or the lite report (`build-report-lite.mjs`). A report can build and still show something wrong. The table pairs what appears on screen with its meaning. A rep is one repetition of a case, and a variant is one version of the app being measured.

| On screen | Report | Meaning |
|---|---|---|
| A variant's column is blank | Lite | Either `grade` isn't a `{metric_id: number}` dict, or all of that variant's reps had a non-ok `status` |
| Header shows fewer variants than were run | Full | A directory not named `baseline` or `v<N>` was silently skipped; rename it and rebuild |
| Y-axis tick like `6.838607594936709` | Full, Summary chart | A formatter is missing |
| Latency, cost or error rate drawn or coloured as though higher were better | Full, Summary chart | A lower-is-better metric is presented in reverse |
| A single blob, absent turns, or `{"type": "tool_use", ...}` in a text bubble | Full, Transcripts tab | The trace writer uses the wrong format; fix it and rebuild |

The first row needs care because one symptom has two causes, so both the `grade` shape and the `status` values deserve a look. Apart from blank columns, the lite report has one more check: its header should give the variant count and case count that were actually run.

The reversed-direction bug matters because a reader's first impression comes out backwards, with a slower or costlier variant looking like the better one.

For the last row, `build-report.mjs <flow> --check` lints the traces and skips rendering.